To save setup time, a developer at a recipe-planning service picks the workspace named Default in her Claude Platform organization as the home for a grocery chain's traffic. When she tries to enable Anthropic's safeguards program there, the change is refused.

The choice of workspace is the cause. Anthropic refuses two changes on the Default Workspace: turning on Enterprise Frontier Safeguards (EFS) and turning off Anthropic Human Review. The fix is to use a workspace other than the Default Workspace.

She should therefore pick a different workspace for the grocery chain and make the change there. If Anthropic refuses it in that workspace too, she should check the Compliance API. It has to be on before EFS can be turned on or Human Review turned off.